**Recovering MCP subscriptions after a STDIO server restart**

Suppose an MCP (Model Context Protocol) server running over STDIO crashes and comes back. Its client's subscriptions ended with the connection, and restoring them is the client's obligation. The client repeats the step that first created them, which it is free to take whenever it likes: sending a `SubscriptionsListenRequest`. The server must confirm with a `SubscriptionsAcknowledgedNotification`, after which notifications flow over the two-way STDIO channel, each labeled with that request's ID. This describes SEP-2575 (created 2025-06-18) as it was accepted. Any subsequent revisions are recorded in the current MCP specification and its changelog.